**Three Raw Video Failures in the Zoom Windows Meeting SDK, Compared**

The Zoom plugin for Claude, in Anthropic's knowledge-work-plugins repository, has a raw video capture guide that sorts troubleshooting for the Windows Meeting SDK into three symptoms. Each one leads to different checks.

| Symptom | Where to look | Test or remedy |
|---|---|---|
| No frames received | Call order and timing, among other checks | Subscribe to your own video first |
| Frames look corrupted | Format, size, plane order, rotation | Save raw YUV and play it with ffplay |
| Dropped frames | Processing load | Lower the resolution, queue, use a thread, skip frames |

When nothing arrives, the first items on the guide's checklist concern sequence. `StartRawRecording()` or `StartRawLiveStream()` must be called before subscribing to a stream, and the code should wait about 500 ms between starting and subscribing. Your own stream is the suggested test subject because it is easier to control.

Corruption calls for checking how the bytes are handled. The data is YUV420 (I420), a format with three planes named Y, U and V, and is not RGB. A buffer holds `width * height * 1.5` bytes, with the planes written and read in the order Y, U, V. U and V are each a quarter size, not half. Rotation also has to be handled correctly. Playing a saved raw YUV file in ffplay verifies the format.

Dropped frames and other performance issues have four listed solutions. The guide suggests calling `setRawDataResolution(ZoomSDKResolution_360P)`, moving processing to a separate thread, adding a frame queue or buffer, and, if processing is slow, handling only every 2nd or 3rd frame.